**Combining progressive discovery with programmatic tool calling in MCP**

Progressive discovery and programmatic tool calling are two Model Context Protocol (MCP) client patterns that work well together. Progressive discovery loads tool definitions into context only as needed, and programmatic tool calling (code mode) has the model write sandboxed code that calls tools. In combination, the model uses discovery tools to identify which tools it needs, loads their schemas, and writes a single script that calls multiple tools in one execution pass. The token cost of tool definitions and the token cost of tool results are both minimized.